**Handing customer rows to a waiting script in Python**

Two customer rows are ready for code that Claude Opus 5.6 is running in container `container_xyz789`. The rows travel as a JSON string in a `tool_result`, added after `history` (the first user message and the paused assistant message). The tool list stays as it was on the first request. The Python SDK call that completes this programmatic tool calling step is `client.messages.create`.

```python
client = anthropic.Anthropic()

tools = [
    {"type": "code_execution_20260120", "name": "code_execution"},
    {
        "name": "query_database",
        "description": "Execute a SQL query against the sales database. Returns a list of rows as JSON objects.",
        "input_schema": {
            "type": "object",
            "properties": {
                "sql": {"type": "string", "description": "SQL query to execute"}
            },
            "required": ["sql"],
        },
        "allowed_callers": ["code_execution_20260120"],
    },
]

result_message = {
    "role": "user",
    "content": [
        {
            "type": "tool_result",
            "tool_use_id": "toolu_def456",
            "content": '[{"customer_id": "C1", "revenue": 45000}, {"customer_id": "C2", "revenue": 38000}]',
        }
    ],
}

response = client.messages.create(
    model="claude-opus-5-6",
    max_tokens=4096,
    container="container_xyz789",
    messages=history + [result_message],
    tools=tools,
)
```